**When an IdP sends roles as a list of objects**

Some identity providers put roles in a list of objects inside the token, such as a separate entry for each application. To get group membership out of that shape, a Claude apps gateway deployment drops `groups_claim` from the `oidc` section of `gateway.yaml` and uses `groups_jsonpath` instead. Check versions before adding it: a gateway older than v2.1.331 won't boot with this key, so each replica needs v2.1.331 or later.